`id` and `partial_key_hint` are two fields of the `APIKey` object returned by the Claude API's Update API Key endpoint (`POST /v1/organizations/api_keys/{api_key_id}`). In the example response, `id` begins with the prefix `apikey_`. The key itself shows up in shortened form in `partial_key_hint`, with the middle replaced by three dots.

```json
{
  "id": "apikey_01BcDeFgHjKmNpQrStUvWxYz",
  "partial_key_hint": "sk-ant-api03-R2D...igAA"
}
```